**Letting a flagged in-house skill through**

Marta's team wrote a reporting skill for Claude Desktop, and it failed the security scan. She has reviewed it and wants to permit it. Her list of wishes also includes letting projects send each other messages and permitting only managed hooks.

Claude Desktop v20.24353.0 (2027-01-05) added a managed key for each wish, and all three sit under `workspace` in JSON. `skillScanningAllowedFingerprints` is a string array that allows skills and plugins that failed the security scan. `projectMessagingEnabled` is a boolean that allows projects to message each other. `allowManagedHooksOnly` is a boolean that allows managed hooks only.

```json
{
  "workspace": {
    "skillScanningAllowedFingerprints": ["<string>"],
    "projectMessagingEnabled": true,
    "allowManagedHooksOnly": true
  }
}
```

Marta puts the skill's fingerprint in place of `<string>`. For plist or registry deployment, the MDM keys carry these same three names.